**No more secondhand summaries from support**

Aisha runs product for a payments dashboard. Every month the support lead sends her a paraphrased list of complaints, and the customers' actual wording gets lost along the way. She has tried pasting tickets into a chat by hand, a few at a time.

Connectors in Claude Cowork solve this by letting Claude work directly with her systems. She adds a connector for each tool she wants Claude to use, and she controls the permissions and access. For feedback synthesis, Zendesk is added as a custom connector. It lets Claude read support tickets and their tags, so product hears what customers are saying verbatim. Google Drive is an optional connector for this workflow, so Aisha can leave it out. With Zendesk connected, her prompt can ask Claude to read the open tickets tagged feedback.